Oscar administers a server that opens automated browsers for a price-research team. Every night he clears out leftover browsers by hand, since agents can open them but have no way to close them or to see which ones they already started.

Each browser is named by a state handle, the `browser_id` string that `create_browser()` returns on his Model Context Protocol (MCP) server. SEP-2567 (created 2026-03-11, status Final) suggests making cleanup available through two kinds of tool. A `destroy_*(handle)` tool lets models release resources they no longer need. A `list_*()` tool lets a model recover after losing track of what it created. Oscar can ask the server's developer to add one of each for browsers, next to the creation tool. Neither tool is required: the suggestion belongs to the proposal's non-normative guidance for servers, so adding one, both or neither is his team's decision.